**`credential_host_in_use` explained**

`credential_host_in_use` is one of two credential error codes with status `409` in the Claude Tag API, a beta for Claude Enterprise organizations only. It means that the `allowed_hosts` in your request covers a host also covered by a read-only credential in the same Bundle. That credential's ID is given in `error.details.credential_id`. Either leave the host out of your request, or go to claude.ai and remove the host from the read-only credential.